On Monday morning a clinical operations manager hears that the sponsor is stopping a multi-site drug trial ahead of schedule, and he has to work out who must be told. Section 10.2 of the protocol produced with Anthropic's clinical-trial-protocol skill (anthropics/healthcare repository) lists five notification steps for early termination.

FDA is notified for IND or IDE studies, the pathways for drugs and devices respectively, within the timeframe that the regulations require. The institutional review board (IRB) is notified immediately and given the reason for termination. All enrolled participants receive a letter explaining the termination. Investigators at all sites are notified. Finally, the study status on ClinicalTrials.gov is updated to "Terminated", together with the reason.